Reverse-tunnel hosts, meaning ngrok and similar tunnel services, are unsupported as endpoints for Inference hooks, the Claude Enterprise feature in which Anthropic calls your AI security server for allow or deny verdicts. Anthropic's network policy blocks these hosts. Host the server on a domain you control instead; placing it behind a TLS-terminating reverse proxy on your own host is one suitable setup.